MYOB is one of the accounts-receivable sources for invoice-chase, a skill in Anthropic's Small Business plugin. According to that skill, MYOB provides outstanding balances per customer with at-risk flags, plus standard payment terms. Access is read-only and covers three financial years of history. MYOB cannot send reminders, so each reminder built from its data either routes to the mail connector or comes back to the owner as copy.